The Official MCP Registry Terms of Service have an effective date of 2025-09-02 and are governed by the laws of the State of California. They apply to accessing and using the official Model Context Protocol (MCP) Registry, which is in preview and hosted at https://registry.modelcontextprotocol.io/ or a successor location. Their scope includes submitting or publishing MCP servers, references to MCP servers, or references to data about those servers and their developers. The terms use the name "Registry Data" for this material, and they also cover related conduct.